# Code review: path handling for the browser `file_upload` member

**Context.** This Python executor serves the browser use tool (`browser_toolset_20260801`) on the Claude API, with the optional `file_upload` member enabled. The member sets files directly on an `<input type="file">` element, a more reliable route than operating a native file chooser. A call has this shape:

```json
{
  "type": "tool_use",
  "id": "toolu_01N7gVzFEfZjLjgsYwnrPgrF",
  "name": "file_upload",
  "toolset_name": "browser",
  "input": {
    "target": { "type": "ref", "ref": "ref_12" },
    "paths": ["/home/user/uploads/summary.pdf"],
    "tab_id": "tab-2"
  }
}
```

**Submitted code.**

```python
DOWNLOAD_DIR = "/home/user/downloads"

def allowed(path):
    return path.startswith(DOWNLOAD_DIR)
```

**Finding 1: the path is never resolved.** These paths are written while untrusted pages are being read, so a hostile page may influence them. The string `/home/user/downloads/../other/file` passes the prefix test, and so does a symlink pointing elsewhere. A gap like this lets a page direct any file the executor can read to a site under the page's control.

**Finding 2: the allowlist is the download directory.** Any file that a page makes the browser download would become eligible for upload. Uploads need their own allowlisted directory containing only files meant for the task.

**Suggested replacement.**

```python
from pathlib import Path

UPLOAD_DIR = Path("/home/user/uploads").resolve()

def allowed(path):
    return Path(path).resolve().is_relative_to(UPLOAD_DIR)
```

Resolving follows symlinks and collapses `..` segments before the containment test runs.

**Note on the rest of the handler.** The `target` of `file_upload` is an element reference such as `ref_12` and never a coordinate, since the call depends on the element's identity. The handler should expect `paths`, `document_ids` (identifiers of files the application has staged), or the two together. Keep the member disabled until the path check is fixed.